**What unit does Anthropic use to decide coverage for its Claude API data arrangements: account, endpoint, or something smaller?**

Coverage comes down to the individual feature, and the feature eligibility table records it for each arrangement. Legacy zero data retention (Legacy ZDR) applies to the Claude Messages and Token Counting APIs, but only for the features that the table lists as eligible. HIPAA readiness, the arrangement for organizations that handle protected health information, applies to the Claude API at `api.anthropic.com`, again only for eligible features in that table. Having either arrangement enabled for your organization therefore doesn't settle whether a given request is covered. Look up each feature the request uses, and read its entry for the arrangement you hold.